The Binder Gauntlet back-tests (`binder-gauntlet/backtests.md` in Anthropic's life-sciences GitHub repository) ran thirteen negatives against PD-L1: eleven presumed non-binders and two negative anchors. Three programs scored them: ESMFold2 in its fast configuration, ESMFold2 in its full configuration with the target's alignment, and Protenix with the alignment. On "all three", the mean of their interface confidence (ipSAE), every negative stayed below 0.25, and none reached 0.5 on any seed of any program. Top7 was highest at 0.24, then the anti-EGFR adnectin at 0.22, the anti-HER2 DARPin at 0.16 and brolucizumab at 0.15. The negatives were presumed, not assayed.